**Running a cloud Claude Code task once or on a cron schedule**

Aiko, a release manager, wants a dependency report produced a single time before a launch, and a separate cleanup job at an irregular rhythm. Her workaround has been to create a repeating job and remember to delete it afterward.

Scheduled tasks in Claude Code on the web cover both cases. The Claude Code 2.1.334 release (December 1, 2026) added One-time and Custom to the frequency menu in the New scheduled task dialog. Aiko picks One-time so that the cloud Claude Code task runs once, and Custom for a cron schedule.

That release also changed cloud scheduled tasks set up manually on claude.ai/code without a repository: most new ones became Claude Code tasks that open there, not Chat tasks. If Aiko creates one without a repository, she should generally expect it to open on claude.ai/code.